# StoreConnect Agent Skills: An Overview

StoreConnect Agent Skills is a plugin listed in the Claude marketplace at claude.com/marketplace/plugins/storeconnect-agent-skills. The listing describes it as "Portable skills and specialist agents for building, reviewing, and operating StoreConnect storefronts and point of sale (POS)." Its scope therefore covers both the storefront and the point-of-sale side of StoreConnect.

The plugin has four kinds of parts.

**A connector.** One StoreConnect connector is included, and it connects to mcp.storeconnect.com.

**Skills.** Each skill covers one subject area of StoreConnect development. Six appear in the listing: `storeconnect-apex-integration`, `storeconnect-components`, `storeconnect-controllers`, `storeconnect-debug-performance`, `storeconnect-forms` and `storeconnect-liquid`.

**Commands.** The three commands begin with a slash, and each carries out one action: `/sc-auth`, `/sc-publish` and `/sc-theme-review`.

**Agents.** Five specialist agents each take on a type of work. Their names are `sc-pos-developer`, `sc-salesforce-manager`, `sc-store-designer`, `sc-theme-developer` and `sc-theme-reviewer`.

The names follow a visible pattern. Skills start with `storeconnect-`, agents start with `sc-`, and commands start with `/sc-`.

The `/sc-auth` command shows how a command relates to a skill. It signs in to one store and then confirms three things: the store, the environment and the signed-in identity. For platform rules and tool-selection rules, its description says to load a separate skill, `storeconnect-platform`. That skill is named in the command's description, although it is not among the six skills that the listing displays.